**Why is there no `organization_id` in the Safety Case JSON in our bucket?** *I thought the files were dumps of the API response.*

They aren't exact copies. Safety Case files, which Anthropic can write to a bucket in your own cloud account, are a second way to read and respond to Safety Cases alongside Claude Platform's Safety Cases API (beta). They use the API's field names, but the set of fields differs.

Both Safety Case files and Safety Notice files omit `type` and `organization_id`, and both add `schema_version`. Safety Case files have two more fields that the API lacks: `transcripts[].object_key` and `derived_data_object_keys`.